Getting a Zoom Smart Summary (an AI-generated meeting summary) running means enabling it and then starting it. The Zoom plugin's example for the Zoom Meeting SDK for Windows, in Anthropic's knowledge-work-plugins repository, puts the same guard before both actions: `handler && !handler->IsForRequest()`. Behind that guard, `EnableSmartSummary()` runs inside `onSmartSummaryStateSupportedButDisabled`, and `StartSmartSummary()` runs inside `onSmartSummaryStateEnabledButNotStarted`. A meeting without support and a start that fails are reported by two other callbacks, `onSmartSummaryStateNotSupported()` and `onFailedToStartSmartSummary(bool bTimeout)`:

```cpp
void onSmartSummaryStateNotSupported() override {
    m_manager->OnFeatureNotSupported();
}

void onFailedToStartSmartSummary(bool bTimeout) override {
    m_manager->OnStartFailed(bTimeout);
}
```